A draft plan at a cruise line has four tasks for fixing login to its onboard-menu MCP server: add a path to the private identity provider, create a connector for that path, enter URLs in a connector setting, and rewrite the metadata. For OAuth through an MCP tunnel in Claude Enterprise, the list is too long.

The first task stays, because both available methods need a tunnel route to the authorization server. The second goes, because that route needs no connector.

The last two are alternatives, and the team completes just one. **Tunnel OAuth configuration** stores the URLs in a connector setting and leaves both metadata documents (the authorization server's metadata and the MCP server's `/.well-known/oauth-protected-resource`) as they are. **Split metadata** edits those documents so that they list one hostname for browsers and a tunnel hostname for Claude.